Connecting an AI agent to an Android device calls for a piece of software that sits between the two. One such bridge in the Claude marketplace is Android-MCP, which its listing describes as lightweight and open-source. The tool runs as an MCP server, meaning a program that exposes tools for an agent to use, and it targets the Android operating system. Users find an "Add to Claude" option on its marketplace page.